Sam administers a build machine where Claude Code runs unattended through `claude -p`. Nobody sits at it to click through prompts, yet the project's MCP server depends on a script that generates its authentication headers, and that script isn't running.

Claude Code runs such a script, called a `headersHelper`, for a project `.mcp.json` or local-scope server only after the project directory is trusted. The trust can be granted without a dialog by setting `projects["<path>"].hasTrustDialogAccepted` to `true` in `~/.claude.json`:

```json
{
  "projects": {
    "<path>": {
      "hasTrustDialogAccepted": true
    }
  }
}
```

Here `<path>` is the folder Claude Code keys the trust on. Sam can't rely on a parent folder's trust or on the automatic trust a `claude -p` session gets for hooks in settings files, because neither counts for this rule. The setting allows the helper to run as an arbitrary shell command.